**Q: I hooked up Gmail in Claude, but it doesn't seem to be the thing for my schedule. Doesn't the Gmail connection cover my calendar too, since it's the same Google account?**

Calendar access comes from a different connector. A connector links Claude to an outside service, and Google Calendar is listed separately from Gmail, with its own documentation page. The Google Calendar connector is the one that lets Claude access your calendar information.

The Gmail connector in the Claude apps works on email. With it, Claude can search your messages, answer questions from them, draft, send, reply, forward, label, move mail to Trash, or mark it as spam. For questions about your schedule, set up Google Calendar by following that connector's page in the Claude apps documentation.